**Blocking all connectors didn't stop web search**

Gareth sets up a restricted role for temporary staff at an events company. He set every connector to "Blocked," then watched a temp ask Claude to search the web and run some code, both successfully.

Connector permissions in Claude Enterprise custom roles don't apply to built-in tools such as web search or code execution. A custom role, the permission set that members set to "Custom" receive through their groups, handles these on separate tabs. The Connectors tab governs only connectors that the organization has added. Built-in features are governed on the Capabilities tab. Gareth should open the temp role's Capabilities tab and turn off web search and code execution there. Permissions are additive, so a temp who holds another role granting those features keeps them.